**Q: I figured exact step-by-step replay would be the sensible default when Claude plays back a recorded computer use demo. Is that what Anthropic recommends?**

No. Anthropic's article "Best practices for computer and browser use with Claude" (May 13, 2026) calls Adaptive mode the best default for most use cases. Adaptive is one of three suggested strictness settings for the playback prompt, alongside Strict and Goal-oriented. In it, Claude is told to use the recorded demonstration as a guide but to adapt to UI changes. Anthropic's reason is that this mode handles minor layout shifts, updated button labels and reorganized menus gracefully. Following the steps exactly is what Strict mode asks for. The guidance covers the Claude 4.6 family and Opus 4.7.